# Questions about missing pictures in Claude Code mods

A Claude Code mod's `Image` element draws a picture where it can and otherwise shows its `alt` text, dimmed.

**I use Ghostty, which is supported. Why does GNU screen hide the picture?**
Any session that runs inside GNU screen gets the `alt` text. The terminal around screen makes no difference.

**Will a background session show the picture if I attach from kitty?**
No. All background sessions display the `alt` text, whichever terminal you attach from.

**My terminal isn't kitty, Ghostty or iTerm2. Can I still get pictures?**
If it draws kitty graphics protocol images with Unicode placeholders, you can set `CLAUDE_CODE_FORCE_TERMINAL_IMAGES` to `1`.

**When should that variable stay unset?**
Avoid it inside GNU screen, inside a tmux version older than 3.3, in a tmux popup, and when tmux has `allow-passthrough` off. In those setups you get no picture, and a box replaces the `alt` text.

**iTerm2 3.5 shows only the text. What is missing?**
iTerm2 needs Claude Code v2.1.305 or later, and it draws the picture only under fullscreen rendering. Run `/tui fullscreen` at the Claude Code prompt. Also leave `CLAUDE_CODE_ALT_SCREEN_FULL_REPAINT` unset, because a value of `1` stops the picture from drawing.

**Which terminals work with no override?**
The list is kitty 0.28 or later, Ghostty, and iTerm2 3.5 or later. Running inside tmux adds its own requirements, starting with Claude Code v2.1.310 or later and tmux 3.3 or later.